**Phase 1 inventory and owners**

The planning phase of a move from Claude Enterprise to Claude Desktop on 3P, the desktop app on a third-party cloud provider, includes an inventory and an ownership list. The inventory covers users, shared projects, skills the organization provides, connectors in use, access programs, restricted models, and custom roles. It also counts Claude Code CLI users and records the server-managed settings, cloud sessions, and claude.ai connectors they depend on. The ownership list names one person each for the cloud account, device management, identity, network, and communications and training.